# Checklist: a PDF task from a backend that signs in as an IAM role

A backend job signs in as an IAM role and asks a Claude Managed Agents agent on Amazon Bedrock (beta) to read a PDF under a one-off system prompt. It posts this body to `/anthropic/v1/sessions`:

```json
{
  "agent": {
    "type": "agent_with_overrides",
    "id": "<agent-id>",
    "version": 3,
    "system": "List the action items in the document."
  },
  "environment_id": "<sandbox-arn>",
  "execution_identity": {"type": "aws_role", "role_arn": "<role ARN>"},
  "initial_events": [{
    "type": "user.message",
    "content": [{
      "type": "document",
      "source": {"type": "base64", "media_type": "application/pdf", "data": "<base64-pdf>"}
    }]
  }]
}
```

- **The role is explicit.** Without `execution_identity` or `role_arn`, the outcome varies: Amazon Bedrock can add a role, the session can take the agent's, or a 400 error can come back.
- **The role is the right one.** `execution_identity` is the IAM role in your account that the session runs as. It is not the execution role of the sandbox in `environment_id`.
- **Only one role field is present.** The top-level `role_arn` is the older name, and pairing it with `execution_identity` causes a 400 error.
- **The override is temporary.** `system` replaces the prompt for this session only, and the agent resource is unchanged. `mcp_servers`, `model`, `skills` and `tools` can be overridden too. `version` fixes agent version 3, whereas null or omission means the latest.
- **The file is inline.** Amazon Bedrock accepts no document or image by URL or file ID. Images travel as base64, documents as base64 or text, and a base64 document must be a PDF marked `application/pdf`.